**November 30, 2026: earliest date for marketplace auto-updates**

November 30, 2026 is the earliest date that the Claude Code 2.1.331 changelog gave for a coming change to plugin marketplaces: a future release on or after that day will turn auto-update on by default. Opting out is done one marketplace at a time, by putting `"autoUpdate": false` on that marketplace's entry. The marketplaces affected are those in managed `extraKnownMarketplaces`.